A dog grooming salon owner has a cold email to a veterinary clinic that runs well past what she intended, and she starts shaving a word here and there. The Slop Test, a reference file Claude uses in the outreach-composer skill of Anthropic's small-business plugin, takes a different approach. It sets a word ceiling for each message type, 120 words for a cold first touch, and says that a draft over the ceiling should be cut rather than tightened.

Three parts go first: the opener, the credentials paragraph and the closing summary. The file's reason is that none of them earn their space. For the salon's email, that means removing the greeting pleasantries, the paragraph about qualifications and the recap at the end as whole pieces.